**Existing Azure Key Vault key, want to use it for Claude CMEK. Command?**

Run `az keyvault key set-attributes` in the Azure CLI or Cloud Shell instead of creating a key:

```bash
az keyvault key set-attributes \
  --vault-name <your-vault-name> \
  --name <your-key-name> \
  --ops wrapKey unwrapKey \
  --tags anthropic-org-<ORGANIZATION_UUID>=true
```

The command adds the organization tag that customer-managed encryption key (CMEK) verification requires, and it limits the key's operations to `wrapKey` and `unwrapKey`. Substitute your Anthropic organization ID, in lowercase, for `<ORGANIZATION_UUID>`. The key has to be one of the supported AES or RSA types.

Two steps remain: create Anthropic's service principal (`anthropic-cmek-client-us`) in your Entra tenant, and assign it the Key Vault Crypto Service Encryption User role on the key.